`claude_project_deleted` is the project deletion activity in the Claude Compliance API Activity Feed, and it has one gap: the feed records no such activity when an organization's retention policy deletes a project. If a project ID returns a 404 `not_found_error` and no `claude_project_deleted` entry names it, the project might still have been removed by retention policy.